**Q: Self-expiring instruction in a Claude API tool loop. Exists? Which models?**

It exists in beta as the turn-scoped system message. Enable `mid-conversation-system-clear-at-2026-08-21` and add `clear_at` to a `role: "system"` entry in `messages`:

```json
{"role": "system", "content": "This app received the following while you were working. The build queue is paused.", "clear_at": "next_user_message"}
```

This replaces injecting a reminder and deleting it later, which edits history and breaks the prompt cache from that point.

Availability matches mid-conversation system messages, on the same platforms and these models: Claude Opus 5, Claude Opus 5.6, Claude Opus 5.5, Claude Opus 4.8, Claude Fable 5, Claude Fable 5.1, Claude Fable 5.2, Claude Mythos 5, Claude Mythos 5.1, Claude Mythos 5.2, Claude Sonnet 5.6, Claude Sonnet 5.5, and Claude Haiku 5.5. Claude Sonnet 5 is not supported. Claude Sonnet 5.5 can ignore reminders sent after every tool result.